**Why do I keep seeing two different Bedrock endpoint names for Claude?**

*I've used `Converse` for a while and figured Bedrock had a single endpoint. Now a teammate's config mentions `bedrock-mantle`. Did something get renamed?*

They are two separate endpoints, and each serves different APIs. Your `Converse` calls go to `bedrock-runtime`, which also hosts `InvokeModel`; that offering is called Claude on Amazon Bedrock. Your teammate is using `bedrock-mantle`, which serves the Messages API at `/anthropic/v1/messages` and is called Claude in Amazon Bedrock. The product names differ only by "on" versus "in", so the endpoint name is the easier thing to check. Pick `bedrock-mantle` when you want the Messages API shape of the Claude API.